Luis runs an online shop and wants a background assistant to log in to his supplier portals while he sleeps. His developer has to decide how the assistant gets to use his passwords.

Always-on agents, which act across many sessions without direct supervision, often need sensitive user credentials like passwords or access tokens to be useful. The pattern recommended in Anthropic's guide "Building always-on agents" is a credential store built as a proxy that sits outside the agent's environment and adds credentials to outgoing requests.

The flow has two steps. First, the agent sends its request without credentials. Then the proxy injects the real credentials before forwarding the request. The guide lists this as one of three permission components, alongside auto mode and deferred tool calls, and says permissions carry the most risk because a run holds the user's access and operates unattended.